**The `anthropic` getter in `MCPClient`**

`anthropic` is a private getter on the `MCPClient` class of the TypeScript Model Context Protocol (MCP) client tutorial. It initializes the Anthropic client lazily, meaning only when it is needed. The `??=` operator creates the client if `_anthropic` is still `null` and otherwise returns the existing one. The key is read from `process.env.ANTHROPIC_API_KEY`.

```typescript
private get anthropic(): Anthropic {
  return (this._anthropic ??= new Anthropic({
    apiKey: process.env.ANTHROPIC_API_KEY,
  }));
}
```